A newsroom's operations dashboard, written in C#, should display how many Claude requests remain after each headline-writing call. The developer already has the HTTP response in hand and needs a way to pull out one header by name, printing it only when it is found.

On a raw response from the Claude C# SDK, meaning the object returned by a call through `client.WithRawResponse`, the method is `TryGetHeaderValues`. It takes the header name, works as an `if` condition, and delivers the values through an `out` variable.

```csharp
using var response = await client.WithRawResponse.Messages.Create(new MessageCreateParams
{
    Model = "claude-opus-5-6",
    MaxTokens = 1024,
    Messages = [new UserMessageParam { Content = "Write a headline about a city marathon." }],
});

if (response.TryGetHeaderValues("anthropic-ratelimit-requests-remaining", out var values))
    Console.WriteLine(string.Join(", ", values));
```

The result is a collection of values, which `string.Join` turns into one line. Rate limit headers share the naming pattern `anthropic-ratelimit-*`.